Academic context is one of three areas in the self-reflection exercise of Claude Academy's AI Fluency for Students course. It asks what the student is studying and at what level, including major, year and specific courses. It also covers the student's strongest and weakest subject areas, the types of assignments they typically work on, and their academic goals for the term and beyond.